**Q: What does "ZDR" mean for Claude Code, and can any paying customer get it?**

ZDR stands for Zero Data Retention. With it, Anthropic doesn't store the prompts and model responses generated during Claude Code sessions after the response is returned. There is an exception: data can be stored where needed to comply with law or to combat misuse, so "zero" isn't unconditional. ZDR isn't something that comes with every paid plan. It is available to qualified accounts on Claude for Enterprise. ZDR concerns storage, which is distinct from training: Anthropic doesn't train models on your code or prompts on Team, Enterprise, Claude API, and cloud provider plans.